To find out whether an MCP server offers event subscriptions, a client looks at the server's `server/discover` capabilities. A client can also signal the extension from its own side through its per-request capabilities, though it isn't required to. Both sides use one identifier, `io.modelcontextprotocol/events`, and this exchange is the capability negotiation step of the MCP Events extension, which is in Beta.